# Decision Record: Why Adalat AI Selected Claude Sonnet 4.5 and Haiku 4.5

**Who decided.** Adalat AI, an Indian legal-tech nonprofit co-founded by CEO Utkarsh Saxena and CTO Arghya Bhattacharya, serves courts in India and the Global South. Its real-time multilingual speech-to-text and AI-powered translation for judges and court staff use Adalat's own models.

**The job Claude does.** In Adalat AI's WhatsApp helpline for litigants, Claude summarizes and translates. Court orders are often long and written in formal English legal jargon. Claude reduces them to clear, actionable takeaways and translates these into the language the user chooses. English, Hindi, Kannada and Malayalam were the options when Anthropic published its case study.

**The outcome.** After evaluating multiple models, Adalat AI selected Claude Sonnet 4.5 and Haiku 4.5.

**The reasons given.**

1. *Fidelity and readability together.* Bhattacharya said Claude consistently produced summaries that stayed faithful to the original document and that non-lawyers could read. In his words, "Other models either oversimplified, losing critical nuance, or reproduced the complexity without making it accessible."
2. *Disciplined reasoning.* Anthropic's case study says Claude was noticeably stronger than the alternatives at staying within the document without speculating or providing legal advice.
3. *Data handling and privacy.* Bhattacharya said this was part of the reason for the choice, because Anthropic's approach aligned with the trust standards that Adalat AI needs to maintain with its government and judicial partners. "In our world, institutional trust compounds slowly and collapses quickly," he said.